**Case study: a busy week of long-running sessions**

A logistics company runs twelve agents on self-hosted Claude Managed Agents and has had risk detection active for two months. Risk detection runs checks in which Claude Haiku 5.5 is called to review agent sessions. During a peak shipping week, the operations lead notices that the agents start few new sessions but keep returning to existing ones, and she predicts that risk detection will have little to review.

Her prediction rests on counting new sessions only. Usage is in fact counted from every session that a check reviews. The company's first check, long past, covered the preceding 28 days. Each daily check since then has covered the sessions that are new and also the sessions that have changed since the check before it. A routing session opened on Monday and extended on Wednesday has changed, so the daily check that follows Wednesday's activity includes it. A week with few new sessions and many altered ones still gives the daily checks plenty of work.

The lead then asks what bounds the spend. The first bound is the daily spend limit: checks stop once spend hits $2,000 USD in a day, measured at list prices. That figure is well above what she wants to spend on a single day, so she turns to the second control, which belongs to administrators. An administrator can select fewer agents to review. The company's administrator goes through the twelve agents with her, and they reduce the selection to the seven whose sessions they most want reviewed. The $2,000 USD limit still applies to the checks on those seven agents.